The cold-start-interview skill of the employment-legal plugin, in Anthropic's claude-for-legal GitHub repository, includes the question "Remote-first or office-based?" among its footprint questions, which it asks when no jurisdiction document has been shared. The footprint is the set of states and countries where the company has employees. The skill gives its reason for asking in a single line: "Remote-first means the footprint keeps expanding without anyone telling you."